Getting a plain string out of a successful Claude Message Batch result means finding the first content block of type `text`, with `""` as the fallback if the message has none. Python's built-in `next()` does both in one expression. The message it searches is found at `result.result.message` in the Anthropic Python SDK:

```python
for result in client.messages.batches.results(batch.id):
    if result.result.type == "succeeded":
        msg = result.result.message
        print(next((b.text for b in msg.content if b.type == "text"), ""))
```